The `web_search` and `web_fetch` tools in Claude Managed Agents execute on Anthropic's servers, away from the session's sandbox container. Their location does not free them from the environment's rules: when networking is `limited` (deny by default), the `allowed_hosts` list binds them. The list is shared with the sandbox, so a host added there for searching or fetching is open to the sandbox too.